When a report of chat project activity needs to show which project a set of numbers belongs to, each row from Get Chat Project Usage supplies both an identifier and a name. This beta Claude API endpoint (`GET /v1/organizations/analytics/apps/chat/projects`) is for Claude Enterprise organizations using an API key with the `read:analytics` scope. In its `data` array, a value of the form `claude_proj_...` is the project's tagged identifier and sits in `project_id`, while the project's name sits in `project_name`.